# Code review: parsing Claude API Message Batch results in Python

This review covers a plain Python script that reads the `.jsonl` file streamed by the Claude API's Retrieve Message Batch results endpoint (beta API reference). A Message Batch is a group of requests, and each line of the file is the result of one of them. The submitted version:

```python
import json

with open("results.jsonl") as f:
    rows = [json.loads(line) for line in f]

for request, row in zip(my_requests, rows):
    save(request, row["result"]["message"])
```

**Problem 1: pairing by position.** `zip` assumes that results come back in request order, and the API makes no such promise. Outputs could be saved against the wrong requests. Match on `custom_id`, the string ID that the developer provides for each request. It must be unique within the Message Batch, so it is safe as a dictionary key.

**Problem 2: assuming every row has a message.** `result.type` can be `"succeeded"`, `"errored"`, `"canceled"` or `"expired"`. The `message` field, a `BetaMessage` with the model's output, belongs to `BetaMessageBatchSucceededResult`. A `BetaMessageBatchCanceledResult` or `BetaMessageBatchExpiredResult` has nothing except `type`, because processing of that request was not attempted. Reading `message` from one raises a `KeyError`.

The revised version, where `requests_by_id` is the application's own mapping from `custom_id` to request:

```python
for row in rows:
    request = requests_by_id[row["custom_id"]]
    result = row["result"]
    if result["type"] == "succeeded":
        save(request, result["message"])
    elif result["type"] == "errored":
        record_failure(request, result["error"])
    else:  # "canceled" or "expired"
        record_not_attempted(request, result["type"])
```

The helpers `save`, `record_failure` and `record_not_attempted` are the application's functions, not part of the API.